**Q: Our office internet was out for half an hour. The workstation never slept, yet `claude remote-control` was no longer running afterward. Shouldn't it have waited for the network?**

It waits, but not indefinitely. `claude remote-control` starts the server mode of Claude Code's Remote Control feature, which lets you drive local sessions from claude.ai/code or the Claude mobile app. When the machine is awake but can't reach the network, server mode gives up after roughly 10 minutes, and the `claude remote-control` process exits.

A half-hour outage is well past that limit, so the server doesn't come back by itself when connectivity returns. You have to restart it on the workstation. This 10-minute exit is specific to server mode; interactive sessions handle outages differently.